Three Kubernetes clusters carry the MCP tunnel for an online florist's delivery assistant in Claude Enterprise. After a credential change, the developer wonders which leftovers to remove and fears deleting something live.

In two clusters, he stored the new connect token (the credential that the tunnel client reads at startup) in a newly created Secret. Before setting the new name, he recorded the old one from `tunnel.connectTokenSecret` in his Helm values. In the third cluster, a secrets tool wrote the new token into the existing Secret, which was kept.

Deletion applies to each cluster where a new Secret was created, so it covers the first two. In each of those, he deletes the Secret whose name he recorded. The third has no old Secret to remove. This comes after the Owner revokes the old token, which itself waits until no install uses that token.